**Are an agent's web tools exempt from the sandbox's network rules?**

*My mental model: the environment's networking config governs commands in the container, while web search and web fetch run somewhere else and always work.*

That model is wrong for Claude Managed Agents. An environment's limited networking extends to web search and web fetch as well. When the environment lists no `allowed_hosts`, a search yields no results and a fetch yields no pages.

The quickstart for the Anthropic Terraform provider (beta) shows the consequence. Its environment uses limited networking with only `allow_package_managers = true` and no `allowed_hosts`, so its agent turns both tools off:

```hcl
tools = [
  {
    agent_toolset_20260401 = {
      configs = [
        { web_search = { enabled = false } },
        { web_fetch = { enabled = false } },
      ]
    }
  },
]
```